**How Claude reaches scheduled runs and tasks in other projects**

While working in a task in Claude Desktop on third-party (3P), Claude can see the user's other tasks regardless of project, along with runs of scheduled tasks. A conversation begun on the home screen usually counts as a task under Unified Claude. This view omits chats and archived sessions, and Claude has no use of it from a chat. It comes from the list of tasks, which is separate from Claude's search of other sessions.